An agricultural co-op's agent compiles soil reports for hundreds of fields. The developer wants a "Paused" badge with a reason underneath, so that agronomists stop asking whether the job died.

The badge can be driven by `workflow_run.status_idle`, an event that Claude Managed Agents (beta) sends for a dynamic workflow run, the multi-thread job an agent starts for work with many pieces. Its payload is the `workflow_run_id`, and it means the run was paused, for example because the session reached its budget. The paused state's name is `idle`.

The reason line needs other information, because the event doesn't say why the run paused; printing "Out of budget" on every such event would be a guess. Coverage also has a gap: a pause after an interrupt might not send the event. A paused run hasn't ended, and one that the budget paused resumes when the budget is raised or removed.